Claude's connector file transfers, which let a user ask Claude to send files to supported connected apps or save files from them, carry two qualifications on the Free plan. First, they work in chats only. Second, the changelog entry that announced them, "Transfer files with connectors", said they were still rolling out on that plan at the time of the announcement.